# Worked example: the ten members with the most Claude Code commits

An admin on a Claude Enterprise plan, holding an API key with the `read:analytics` scope, wants the ten users with the highest Claude Code commit count for the week of March 2 to 8, 2026. The Claude API's List User Activity endpoint answers in one request:

```
GET /v1/organizations/analytics/users?starting_date=2026-03-02&ending_date=2026-03-09&order_by=claude_code_metrics.core_metrics.commit_count&limit=10
```

**The range.** `starting_date` is inclusive and enables rollup mode, so each user gets one row aggregated over the week, which stops before the exclusive `ending_date`. Addable counters are summed across days. Distinct counts are not summed where that could double-count: depending on the field they are recomputed exactly, approximate (typical error under 2%), null, or, for creation-event counts, an exact per-day sum.

**The sort field.** `order_by` defaults to `email_address`. It also accepts `last_activity_date` (only with `starting_date`), `web_search_count`, and selected metrics under `chat_metrics`, `chat_cowork_unified_metrics` (only where Chat and Cowork unified is available), `claude_code_metrics.core_metrics`, `cowork_metrics`, `design_metrics` and `office_metrics` (excel, outlook, powerpoint, word). Any unsupported value returns 400.

**The direction.** No `order` is needed here. It defaults to `desc` when `order_by` names a metric, which produces a top-N ranking, and to `asc` for the endpoint's sort column. Adding `order=asc` would list the lowest counts first.

**The page.** `limit` accepts 1 to 1000 and defaults to 100. Ranks 11 to 20 come from passing the response's `next_page` value, an opaque cursor, as `page`.

The same sort cannot rank groups: `order_by`, or `order` alone, returns 400 when the request also has `group_by[]`.